An interactive fiction app streams long scenes from Claude. Now and then a scene stops after three paragraphs with `stop_reason: "refusal"`, and the developer planned to write code that hands the half-written text to another model to finish.

That logic already exists in the Claude SDKs' client-side refusal fallback middleware, a beta feature in Python, TypeScript, C#, Go, Java, PHP and Ruby that retries refusals on a list of fallback models. On a streaming request, the fallback model picks up from the partial output whenever the refusal allows it. Should the Claude API reject the retry in that continuation form, the middleware resends it one time without the continuation. A refusal partway through a stream is retried only when it carries a credit token, so the developer should still handle one that reaches the app.